**Get and Update Service Account Workspace Member**

Get Service Account Workspace Member and Update Service Account Workspace Member are Claude API Organization endpoints for one service account that is a member of a workspace. `GET` retrieves the member, and `POST` to the same path updates it. Both require an OAuth access token with the `org:admin` scope, from `ant auth login --scope org:admin` or a workload identity federation rule. Admin API keys are not accepted.

```
GET  /v1/organizations/workspaces/{workspace_id}/service_accounts/{service_account_id}
POST /v1/organizations/workspaces/{workspace_id}/service_accounts/{service_account_id}
```